Claude Tag API is the name of a beta feature of Claude Platform that is open to Claude Enterprise organizations only. Among other things, it manages the credentials held in a Claude Tag Bundle. Calls to those credential endpoints are authenticated with an Enterprise Admin API key, which travels together with the Claude Tag API headers. The feature's beta header value is `experimental-claude-tag-2026-10-21`.